`getting-started` is a component of Bing Webmaster Tools by Markifact, a plugin in the Claude marketplace. According to the plugin's listing, it teaches how to use the Markifact plugin to discover and run marketing operations, select connections and accounts, and work with files. The listing gives its intended use as "onboarding or guidance on the plugin's workflow."